Eleven sources are listed for an HR investigation into harassment, discrimination or retaliation, eleven for financial misconduct, eleven for executive misconduct, and ten for a whistleblower matter. In all four lists an item has an `id`, a `source` description, a `status` that starts as `open`, and a `notes` field. The financial list begins this way:

```yaml
sources:
  - id: 1
    source: "Expense reports — subject, relevant period"
    status: open
    notes: ""
```

These are the sources checklist templates of the internal-investigation skill, found in the employment-legal plugin of Anthropic's claude-for-legal repository.